Anthropic's AI-native SDLC playbook (August 21, 2026) gives two follow-up steps for Claude Security, the hosted codebase scanning service. Once a fix is released to production, the team adds an eval for that vulnerability class to its continuous eval suite, so the configuration steering the agent is tested against that class from then on. Findings are also exported as CSV or Markdown, or sent by webhook, so the organization's existing tracker and audit systems remain the system of record.